**Is it right that Virginia actually ordered its agencies to use AI for reviewing regulations after working with a startup?**

Yes, according to Anthropic's November 2025 article on YC startups. The article says Virginia's governor was so pleased with the work of Vulcan Technologies that he signed Executive Order 51, which mandates that all state agencies use "agentic AI regulatory review." Vulcan, a Y Combinator S25 company that builds with Claude Code, had won a contract with the governor's office over established consulting firms, and its AI-powered analysis identified redundant and duplicative regulatory requirements in the state.